Cmd+\ (Ctrl+\ on Windows) opens the properties panel in Claude Design and moves keyboard focus into it. Pressing the shortcut again closes the panel, and focus returns to the "Properties" button in the top bar. Color, font, and other pop-ups in the panel take focus when they open, and Escape closes them. When you choose a text color, the color picker tells you whether its contrast against the background is good or poor.